**Why a promoted MCP extension can still be Beta or Stable after its SEP is Final**

Reaching Final only puts the specification text into the core draft. The extension's stage stays as it was until the core revision that includes the feature (R) is released as Current. From then on, changes are made to the core specification, while the extension's final revision still defines behavior for older protocol revisions. SEP-3392 (Extension Lifecycle, created 2026-09-25) preserves that final revision, topped by a notice that points to the SEP and the matching core text, at `specification/archived/<name>` in the Model Context Protocol extension's repository.